# How to manage hooks, permission rules and sub-agents in the Claude Code VS Code extension

These steps use three interfaces that Claude Code 2.1.269 (September 11, 2026) added to its VS Code extension.

## Edit a hook

1. Open the command menu and choose the Hooks dialog, which that release placed there.
2. View the hooks listed for the session.
3. Add, edit or remove a hook in user, project or local settings.

Three kinds of hook were left read-only: managed hooks, plugin hooks and session hooks. The dialog does not change them.

## Add or remove a permission rule

1. Open the Permission rules dialog, which lists the permission rules.
2. Add a rule to user, project or local settings, or remove one from those settings.

The read-only group differed from the one for hooks. Here it consisted of startup-option rules, session-only rules and managed rules. The release described this dialog as adding and removing rules, whereas the Hooks dialog could also edit its entries.

## Inspect or stop a sub-agent

1. Find the footer pill that reads "N agents".
2. Use it to open the agent map, which shows the session's sub-agents with one card for each.
3. Read an agent's transcript from the map. Transcripts were introduced as read-only.
4. Choose Stop agent to end one.

For a running account of the work without the map, switch to Focus view. Version 2.1.269 added live progress rows for running subagents there, positioned under the tool-call groups.